The claim chart produced by the infringement-triage skill (ip-legal plugin, Anthropic's claude-for-legal repository) is a first pass, meant to identify the strongest and weakest mappings between claim elements and the accused product. For a detailed element-by-element chart suitable for infringement or invalidity contentions, the skill directs users to run:

```
/litigation-legal:claim-chart
```

That command builds the full chart with pin cites, claim construction flags, dependent claims and the verification workflow that contentions require.